**Which settings conflict with each other on the Anthropic C# and Java clients? Just key vs. token?**

Each SDK has a third one. In the C# SDK v13, the credential is one of `ApiKey`, `AuthToken` or `ClientOptions.Credentials`. In the Java SDK v3, it's one of `apiKey`, `authToken` or `configurationProvider`, on the `AnthropicOkHttpClient`, `AnthropicOkHttpClientAsync` and `AnthropicBackend` builders. Setting two throws an `ArgumentException` in C#, and makes `build()` throw an `IllegalStateException` in Java.

Neither SDK counts `null` as a credential, and Java also ignores an empty `Optional`. In C#, that's how you swap credentials in `ClientOptions` that you built yourself: set the old property to `null` first, then set the new one.